Migrating a computer use agent to Claude Opus 5.6 can involve two edits instead of one. The declaration in the Messages API request must stop naming an earlier tool version, which can trigger a 400 error. The agent loop changes too when the agent previously ran on Claude Sonnet 5, Claude Opus 5, or Claude Opus 4.1, 4.5, 4.6, 4.7 or 4.8. Both edits stem from the toolset that Claude Opus 5.6 requires, `computer_toolset_20260801`.